**Asking an Enterprise admin for a higher usage limit from Claude Code**

Members of an Enterprise organization who need a higher usage limit can ask their admin for one from Claude Code. As of the August 27, 2026 release, version 2.1.248, this request was opened to Enterprise trials, self-serve Enterprise, and Enterprise organizations whose billing runs through AWS Marketplace. The command for making the request was `/usage-credits`.